A backend developer at a publishing firm was writing an internal tool that shows what each role in his organization is allowed to do. He wanted the names in his code to match the official ones, so he needed to know what the Claude API calls a single permission belonging to a role.

The name is `RBACRolePermission`. In the Claude API's organization reference for RBAC roles, an RBAC Role Permission is represented by the `RBACRolePermission` object. It is documented on the Permissions page, together with List RBAC Role Permissions, the endpoint that lists the permissions an RBAC Role grants:

```
GET /v1/organizations/rbac_roles/{rbac_role_id}/permissions
```

He named the type in his own tool `RBACRolePermission`, with the same capitalization, so that a teammate reading the code could find the matching object in the Claude API reference.